**Stopping Claude Code from connecting to a remote MCP server**

To keep terminal Claude Code away from a specific remote MCP server, even one a developer configured personally, an administrator adds a matching URL entry in the Enterprise Admin Console. The entry goes in **Blocked plugin MCP servers** at **Organization settings > Desktop 3P > Connectors**. The change doesn't cut off an open session, because a developer-added server that was running before the block continues to respond in that session.